Ben, a grant writer, gives Claude one long request: read the funder's rules, summarize his project, draft the proposal and check it for gaps. The results are uneven, and details drift between parts. Prompt chaining fits his problem. It means splitting a complex task into smaller subtasks and handling each with its own prompt. Reference answers in the evaluation set of the Claude Cookbook guide "Retrieval augmented generation" (July 2, 2024) give the reason: each subtask gets Claude's full attention, which improves accuracy and reduces errors and inconsistencies compared with doing everything at once. Ben can turn his request into four prompts, one each for the rules, the summary, the draft and the check, and run them in order.